A translation kiosk vendor ships one codebase to customers on different clouds, plus a background agent on Claude Managed Agents. A single flag turns on quicker responses everywhere. With Claude Fable 5.2, that flag must branch by platform.

Fast mode is switched on differently in each place. On Claude Models on Google Cloud, both Anthropic managed and Google managed, send `speed: "fast"`; Google Cloud sets the prices for the Google managed option. In Microsoft Foundry, fast mode is supported for deployments hosted on Anthropic and has its own model ID: send requests to a `claude-fable-5-2-fast` deployment and leave `speed` out. In Claude Managed Agents, remove `speed: "fast"` from the agent's `model` object. Remove it also on any platform or hosting option where fast mode isn't listed for the model being adopted.